**I dropped my status line script in my home directory on Linux and pointed Claude Desktop at it. It never runs. Isn't any executable path fine?**

It isn't. In Claude Desktop on 3P, the required `command` attribute of `sessionStatusLine` (since 4.4212.0) is the full local path to a file that users must not be able to change.

- **macOS and Linux:** a program, or an executable script starting with `#!`. The file and every parent folder must be owned by root and not writable by group or others. It cannot be under `/home`, `/net` or `/Volumes`.
- **Windows:** an `.exe`, `.ps1`, `.cmd` or `.bat` file under a Program Files folder on the Windows drive.

A file that breaks these rules does not run, and the log says why.